# Design note: handling worktree resume outcomes in an Agent SDK application

**Context.** Our application resumes Claude Code sessions through the Agent SDK. Some of those sessions were working in a git worktree, a separate checkout that keeps their file edits apart from other sessions. Claude Code can't always return a resumed session to that directory, and the application needs to tell the outcomes apart.

**Two outcomes.** In the Agent SDK, as in non-interactive `claude -p` runs, the prefix of the message decides what happened. With `Notice:` on stderr, the session keeps running but is no longer isolated. With `Error:`, the resume was refused and nothing runs.

**The continuing case.** A removed worktree yields `Notice: the worktree <path> for this session no longer exists...` or `was partly removed...`. Claude Code prints it and proceeds, just as an interactive resume would. We log these lines, because a run that succeeded may have done its work outside the worktree.

**The refused case.** With `--output-format stream-json`, the refusal also appears on stdout as a `result` message. Its subtype is `error_during_execution`, and its `errors` array holds the same text as the error. That gives the application a reason to show, where it would otherwise have only a non-zero exit.

**Branching.** We switch on the result's `startup_failure_reason` field and don't match error text:

- `worktree_unverified` for the `could not verify worktree` error
- `worktree_resume_refused` for both the `cannot resume into worktree` and `The worktree binding is kept` errors

**Version requirements.** Before Claude Code v2.1.260, a worktree-resume refusal emitted no `result` message at all. Before v2.1.274, the result had no `startup_failure_reason` field. This design therefore needs v2.1.274 or later.